Claude Code's auto mode, in which a classifier reviews tool calls instead of the user, remained opt-in on six offerings as of Anthropic's August 7, 2026 announcement: Claude Enterprise, the Claude API, Claude Platform on AWS, Amazon Bedrock, Google Cloud's Agent Platform, and Microsoft Foundry. The stated reason was to give admins time to review the change. Anthropic said it planned, working with its cloud partners, to make auto mode the default across all of them in the coming month and to stop charging for the classifier's token overhead. Until then, Enterprise admins could set it as the default through managed settings.